Enterprise-managed authorization is a Claude feature that Anthropic announced in beta on June 18, 2026. It lets an administrator provision MCP connectors for an entire organization through that organization's identity provider (IdP). Okta is the first identity provider supported. The feature is aimed at IT staff and admins who manage Claude for their company.